Which sessions are worth recording when a language-practice app on Claude Fable 5.2 loses reasoning only now and then? The app shortens very long lessons, lets learners switch on a dictionary add-on partway through, and reopens yesterday's lesson from its database.

Each of those moments can alter content that was already sent. Preserved thinking, the Claude API check that ties each `thinking` block's `signature` to the system prompt, tools and messages before it, drops the block or fails the request after such a change. The captured set should therefore hold three particular conversations alongside normal ones: one long enough to set off compaction or truncation, one in which a plugin or tool connects mid-session, and one resumed from storage or after a restart. These apply where the product has the behavior, so an app with no plugins skips the second.